**Screenshot token cost in Claude computer use**

Anthropic's May 2026 article "Best practices for computer and browser use with Claude" puts the cost of one screenshot at roughly 1,000–1,800 tokens, depending on resolution. Every action a computer use agent takes generates a new image, so screenshots accumulate fast. Once the system prompt, tool definitions and text content are accounted for, the article says, a 200k context window can fill up in well under 100 screenshots.